A group spend limit in Claude Enterprise (usage-based billing) assigns one monthly limit to every member of a group. The amount is applied to each person separately, and it is not a cap on the group's combined spend. A member who also has an individual spend limit is governed by that individual limit instead, because it takes precedence. Usage can go slightly past a limit before it pauses.